After a hotel chain retires its old loyalty-points tool, the concierge agent tells staff that a lookup failed. The developer searches the session's events for the failed lookup and finds nothing.

The empty trail is expected in Claude Managed Agents with async tools (beta, header `managed-agents-2026-04-01`). The agent works by starting scripts, and a script reaches files, the network, and credentials only through calls. When the agent or a script calls a tool that the session doesn't have, such as a removed one, the call doesn't run and has no event, and the agent gets an error. A tool call that the agent makes outside a script has the same outcome.

One failure looks different: a call to a tool of an MCP server that the API couldn't use also fails, but it can have events. Events alone therefore don't show every failed attempt.